Since the auto-generated result block cannot be reached through any callback in the Claude PHP SDK's tool runner (beta), a field such as `cache_control` gets there only if the application does the runner's work for that turn. It finds each `\Anthropic\Beta\Messages\BetaToolUseBlock` in `$message->content`, runs the tool on the block's input, and writes an array that points back to the call by its ID.

```php
$toolResults[] = [
    'type' => 'tool_result',
    'tool_use_id' => $block->id,
    'content' => $searchDocuments->run($block->input),
    'cache_control' => ['type' => 'ephemeral'],
];
```

Here `$searchDocuments` is the tool registered with the runner, and its `run()` method produces the content.